**Claude Desktop's SSH sign-in helpers**

`claude-ssh-askpass.exe`, `claude-ssh-broker.exe`, and `claude-ssh-proxy.exe` are Claude Desktop's SSH sign-in helpers on Windows. An application control policy must allow them by their publisher, `Anthropic, PBC`, because their folder changes with each update. The rule should match any product name and any file version. If Windows refuses to start the helpers, `ssh` can't show its prompts, and it refuses a host whose key isn't on record.